**Besides the final idle, is there any other event that should stop my loop over a Managed Agents session with dynamic workflows?**

There is one: `session.status_terminated`. A client following workflow runs in Managed Agents (beta) leaves the loop on that event with no further test, whether or not its set of open run IDs is empty.

```python
case "session.status_terminated":
    break
```

In TypeScript the case is `break loop;`, using the label on the `for await` loop. The two exits differ: the idle exit requires `end_turn` and no open run, while the termination exit is unconditional. A run ended by the session being archived or terminated gets no ending notice and no agent turn; `session.status_terminated` follows instead, so don't wait for an `end_turn` idle there.